**Q: How fast can a dashboard poll Claude Tag data? It only ever sends `GET` requests.**

Plan around 2 requests per second sustained. The Claude Tag API, a beta for Claude Enterprise organizations that manages Claude Tag in Slack, counts every `GET` as a read and draws it from one read budget per organization. That budget allows a burst of 120 requests and then refills at a steady 2 per second. A dashboard that opens with a flurry of calls can spend up to 120 at once from a full budget, but after that its pace is held to the refill rate. Any read beyond the budget is answered with `429 Too Many Requests`. `POST` and `DELETE` requests have a separate budget and don't draw on this one.